An engineering lead is planning tickets for a feature that lets workshop hosts divide attendees into teams from a custom Windows client. She asks how many stages the host's side involves and what order they run in.

The Zoom plugin for Claude, a partner-built plugin in anthropics/knowledge-work-plugins, lays out the host side of its breakout room workflow for the Zoom Windows Meeting SDK in five steps:

1. Configure options.
2. Create rooms.
3. Wait for the `onCreateBOResponse` callback.
4. Assign users.
5. Start the rooms.

Steps 1 and 2 run in the handler `OnCreatorRoleReceived`, which ends with the wait in step 3. Steps 4 and 5 run in `OnRoomsCreated`. A typical host holds the Creator, Admin and Data roles, and the steps draw on all three: Creator configures and creates, Creator and Data together preassign users, and Admin starts the rooms.